# Decision guide: is fakechat the right plugin?

fakechat belongs to Anthropic's set of channel plugins for Claude Code, together with Discord, iMessage and Telegram. Its files are in `/external_plugins` in the anthropics/claude-plugins-official repository on GitHub. The questions below compare a need with what fakechat offers.

**Do you want to test the channel contract without an external service?** That is fakechat's purpose. It supplies a simple browser UI: typed messages reach your Claude Code session, and the assistant's replies come back in-thread.

**Must conversations last, or be searchable?** fakechat does not fit. It keeps no history, offers no search, and is fresh on every reload.

**Will you use several browser tabs?** The plugin is meant for a single tab.

**Does your test depend on an access.json file or a skill?** fakechat has neither.

**Are you looking for a messaging bridge?** The README says fakechat is not one. It calls the plugin a dev tool and states that it is not a real channel.

If fakechat fits, setup takes two commands. Run `claude` to start a session, then install the plugin from within it:

```
/plugin install fakechat@claude-plugins-official
```

Afterwards exit and start again with the channel flag, because the server won't connect without it:

```sh
claude --channels plugin:fakechat@claude-plugins-official
```

The repository's README attaches a warning to plugins in general: make sure you trust a plugin before installing, updating or using it.